Before signing off a migration plan, the lead engineer of a property-listing generator needs to know which of its Claude features will survive the move to Claude Models on Google Cloud (Anthropic managed). She has started a spreadsheet and is testing each row by hand.

A simpler rule covers most rows: this Anthropic-operated platform has the feature availability of the first-party Claude API. Streaming, tool use, prompt caching (5-minute and 1-hour) and token counting are therefore available, and task budgets are in beta with the header `task-budgets-2026-03-13`.

Her attention belongs on the features that have their own status on this platform: fast mode, MCP tunnels, computer use tool versions, self-hosted sandboxes, user profiles, server-side `fallbacks`, per-message `effort`, fine-grained tool streaming, `inference_geo`, thinking block-binding controls, Managed Agents webhooks and OpenTelemetry tracing of API spans. Vertex AI's availability is not a guide here.